`role` and `content` are the two keys of each dictionary in the `messages` list that the Anthropic Python SDK passes to Claude through `client.messages.create`. In a one-question request, `role` is `"user"` and `content` is the question as a string. The same call names the model and sets `max_tokens`:

```python
import anthropic

client = anthropic.Anthropic()
response = client.messages.create(
    model="claude-opus-5-6",
    max_tokens=16000,
    messages=[{"role": "user", "content": "What is the capital of France?"}],
)
```